Marek, a freelance developer, has been hired by an architecture studio to build a chat assistant for its Zoom workspace. He knows a language model will be involved but is unsure in what order the pieces should run.

The team-chat skill of the partner-built Zoom plugin, in the anthropics/knowledge-work-plugins repository on GitHub, recommends a five-step flow for connecting a large language model (LLM) to Zoom Team Chat:

1. Receive the `bot_notification` event.
2. Extract the user text and the channel context.
3. Classify the intent with your LLM.
4. Execute safe backend actions.
5. Send a structured response back to Team Chat.

The LLM appears only at the third step, so Marek needs the text and channel context ready before he calls it. His backend acts on the classification, and the loop closes when the structured response reaches Team Chat. The skill points to its Chatbot Setup page as an implementation reference.